**Some of our Claude prompts are very long. Can I trust a per-token rate that I calculated from the cost and usage reports?**

It depends on the model. Some Claude models have prices that change with prompt length, which Anthropic's Pricing page lists as long context pricing. For such a model, check the derived rate against the Pricing page before you use it. A derived rate here means an amount from `GET /v1/organizations/analytics/cost` divided by the matching token count from `GET /v1/organizations/analytics/usage` in the Usage and Cost Analytics API. Group both reads by `model` and `service_tier`, and add `context_window` where prices differ by it. Even with that grouping, do the Pricing page comparison before the rate goes into a report or into code.